**Q: English isn't my first language. Will Claude work for me, or is it English only?**

Claude is not limited to English. Its training in English is extensive, and it also performs well in many other common languages. With less common languages, Claude has some ability to communicate, so if yours is one of those, try a few messages and judge the results. Claude also has extensive knowledge of programming languages, which matters if you plan to ask about code.

You can select a preferred language in your Claude settings. The Claude Help Center article "How to use Claude in your preferred language" gives the instructions for doing that.